**Is there a C# package from Anthropic for Bedrock?**

*Our team writes .NET services and works with Bedrock. A coworker said Anthropic's C# SDK has something for it, but couldn't remember what it was called. What should I look for?*

Look for `Anthropic.Bedrock`. It is the Bedrock provider package of the Anthropic C# SDK, and it is maintained in the anthropics/anthropic-sdk-csharp workspace together with the core `Anthropic` package.

Take care with one similar name: the same workspace also contains `Anthropic.Aws`, the AWS provider, which is a different package. For Bedrock, the package is the one with Bedrock in its name. Its release notes and version history are in the changelog that `Anthropic.Bedrock` maintains for itself.